The developer of a Go chess-coaching app has been told by a teammate to add Anthropic's advisor tool. All of the app's requests go through `client.Messages.New`, and he has been scanning the non-beta tool structs, such as `WebSearchTool20260318Param` and `MemoryTool20250818Param`, for a similar name.

He is looking in the wrong namespace. In the Anthropic Go SDK, the advisor tool lives in the beta namespace, the part of the SDK whose type names start with `Beta` and whose calls go through `client.Beta`. The struct that declares the tool is `BetaAdvisorTool20260301Param`, with the version suffix `20260301`, and it is used on `client.Beta.Messages.New`.

For the coaching app, this means that any request carrying the advisor tool moves from `client.Messages.New` to `client.Beta.Messages.New` and declares the tool with `BetaAdvisorTool20260301Param`.